Charging Claude for M365 costs back internally, or reconciling them in financial records, is helped by spend figures split by seat and by surface. On Team and Enterprise plans, an administrator gets both splits by downloading a CSV export from the usage analytics dashboard of the admin console. Claude for M365 refers to Claude for Excel, PowerPoint, Word, and Outlook. The export serves this purpose only if people sign in directly with Claude accounts, and it does not cover access through third-party platforms such as Amazon Bedrock or an LLM gateway.